An appliance maker's support assistant sends the same repair manual with every customer question. The company buys Claude through Microsoft Foundry, a sister brand uses Amazon Bedrock, and the developer wonders whether avoiding repeat processing of the manual means switching providers.

Both brands can stay where they are. Prompt caching, which lets a request resume from a stored prompt prefix, is available through the Messages API for all models on Amazon Bedrock, Amazon Bedrock (bedrock-runtime), Claude Models on Google Cloud (Google managed), and Microsoft Foundry. On these four platforms, the Messages API is the API listed for the feature.

Caching in the Messages API is opt-in through `cache_control`. For this assistant, the breakpoint, which marks where the cached prefix ends, belongs on the last block that stays identical across requests: the end of the manual, before the customer's changing question.